**Reviewing a teammate's browser executor for `claude-sonnet-5-5`. Every catch block returns one generic failure line. Worth flagging?**

Yes. With the Claude API's browser use tool (`browser_toolset_20260801`), the text of an `is_error: true` result is what `claude-sonnet-5-5` reads to adapt its next action, so it should give the cause and, where possible, the next step. A bare `Error: navigation failed` leaves nothing to act on. This version names the URL and the timeout:

```text
Error: Navigation to https://example.com/status timed out after 30 seconds. The page may be unavailable.
```

For an element reference (an ID like `ref_3`) that no longer matches the page, say how to recover:

```text
Error: ref_3 is stale or not found on the current page. Re-read the page to get fresh references.
```

Ask for a specific message for each kind of failure.